A bot's github.com pull request can lack any explanation from Claude Code's PR Steward while the explanation sits on a different bot pull request. That can happen when the repository's list of bots is unreadable to PR Steward, so check other pull requests from bots for its comment. The remedy is to repair the `steward:` block in `.claude/skills/steward/SKILL.md`.